A developer at a bicycle rental company has begun hand-writing an adapter for each of the thirty tools on an internal MCP (Model Context Protocol) server, retyping every name and description so a Claude agent can call them.

The Anthropic SDK's client-side MCP helpers remove most of that work for Claude Managed Agents (beta) in a self-hosted sandbox. They convert the server's tools into runnable tools that the worker, the process executing tool calls, accepts: `async_mcp_tool()` in Python, `mcpTools()` in TypeScript, and `mcp.NewBetaTools()` in Go. Names and descriptions are kept as the server wrote them, and most schemas go through unchanged.

What remains is a review of each custom tool declaration against the Managed Agents API rules. Where one breaks a rule, the developer renames, trims, or inlines: for example, renaming a tool called `read`, trimming a name longer than 128 characters, or inlining a schema that uses `$ref`.